Expect back-and-forth rather than a single finished answer when auditing Claude API costs. If a possible saving cannot be judged without more context, the developer is consulted, and the same happens before any step that would spend real money, such as a paid run of the eval to measure baseline cost. The prompt audit does not work this way. Involving the developer at these points is a deliberate property of the `/claude-api cost-optimize` workflow.